A new support ticket may repeat one that is already open or describe a problem that is already documented. If a duplicate turns up, the new ticket is linked to the existing one and the customer is told that it is a known issue being tracked. Looking for such duplicates and known issues every time, and doing so ahead of routing, is a best practice named in the `/ticket-triage` skill of Anthropic's customer-support plugin.